What should an agent do when its conversation is on course to fill the context window, or to overflow it? On the Claude API, the earlier portion can be condensed into a summary on the server, and the result is held in a dedicated block. The pattern is named compaction and the block is a compaction block. Developers who adopt it must get the handling of `response.content` right, since that handling is critical.